**Multi-policy redrafts and applying changes are future work**

Redrafting several policies at once would be the job of a `:package` command for multi-policy fan-out, and the "apply" workflow would be the job of an `:apply` command with an approval gate. Both are described only as future skills. The existing skill handles a single gap in a single policy and yields a single memo, covering neither task. That skill is `/policy-redraft`, in the regulatory-legal plugin of Anthropic's claude-for-legal GitHub repository.